**Why `/tui fullscreen` can print an explanation and not switch**

A Claude Code user types `/tui fullscreen`, the command that normally switches to fullscreen rendering, and receives an explanatory message while the output remains plain scrolling text. This is the expected result in one mode, where every session except an attached background session is always drawn as plain scrolling text and the fullscreen command explains itself in place of changing the display. The mode that produces this behavior is screen reader mode.